# Code Review: History Handling in a Claude Sonnet 5.5 Tool Loop

The submitted Python SDK code prepares the follow-up Claude API request after a tool call made with extended thinking. Thinking blocks are the content blocks that carry Claude's reasoning.

```python
first_thought = [b for b in response.content if b.type == "thinking"][0]
print(first_thought.thinking)

kept = [b for b in response.content if b.type in ("text", "tool_use")]
messages[0]["content"] = messages[0]["content"] + " Thanks!"
messages.append({"role": "assistant", "content": kept})
messages.append(tool_result_turn)
```

**Comment 1, the `[0]` index.** This assumes a thinking block always exists. Adaptive thinking on Claude Sonnet 5.5 sometimes produces none, `"xhigh"` effort and a tool-use prompt notwithstanding. Check whether the list is empty, and resend the request a few times if a block is really needed.

**Comment 2, the `kept` filter.** No error will flag this line, since the API takes a replayed turn that lacks its thinking blocks. Claude then resumes the task without the reasoning that preceded the tool call. Please keep the blocks.

**Comment 3, redacted blocks.** Adding only `"thinking"` to the tuple would still lose `redacted_thinking` blocks. Nobody can read their content, but they must stay in the history too.

**Comment 4, editing `messages[0]`.** On Claude Sonnet 5.5 a thinking block is bound to the system prompt, the `tools` array and every message before it. Once the blocks are restored, this edit leaves them mismatched with their conversation. Leave earlier turns alone.

Revised version:

```python
thinking_blocks = [b for b in response.content if b.type == "thinking"]
if thinking_blocks:
    print(thinking_blocks[0].thinking)

messages.append({"role": "assistant", "content": response.content})
messages.append(tool_result_turn)
```